For a platform team that wants a Claude Managed Agent to produce a financial model as a file artifact, Anthropic's anthropics/financial-services repository offers a template covering discounted cash flow (DCF), leveraged buyout (LBO), 3-statement and comparable-company (comps) models. That template is called Model Builder, and its files sit under `managed-agent-cookbooks/model-builder`.